**Decision Guide: Fulfill a Data Subject Request or Deny It**

This guide follows the compliance-check skill in Anthropic's Legal Productivity Plugin, which tells legal teams to check for exemptions before fulfilling an individual's request about their personal data. The skill does not provide legal advice.

**Has all the data been found?** The response process starts by gathering all of the requester's personal data across systems.

**Does a common exemption apply?** The skill lists five that recur across regulations:
- establishing or defending legal claims
- legal obligations that require retention
- public interest or official authority
- freedom of expression and information, which applies to erasure requests
- archiving in the public interest, or scientific/historical research

**Does something specific to the organization affect the answer?** Data under a litigation hold (a legal hold) cannot be deleted. Financial records, employment records and other categories may carry mandatory regulatory retention periods. Fulfilling the request might also adversely affect the rights of third parties.

**If an exemption applies,** apply it and document the basis. The response then explains why the request cannot be fulfilled, in whole or in part, and any denial, full or partial, cites its specific legal basis.

**If nothing stands in the way,** prepare a response that fulfills the request.

**To finish,** complete the last two of the skill's six response steps. Inform the requester of their right to lodge a complaint with the supervisory authority. Then document the response and retain records of both the request and the response.